Museum staff dictate notes about new acquisitions, and a Python service routes each note to one of three cataloging functions. The developer maintains two retry paths: one for replies with no function call, and one for calls whose arguments don't fit the schema.

A pair of Claude API settings covers both cases. Setting `tool_choice` to type `any` means Claude must call one of the tools and picks which. Strict tool use, enabled with `strict: true` on the tool definitions, covers the inputs. Combined, they guarantee a tool call whose inputs match the schema.

```python
response = client.messages.create(
    model="claude-opus-5",
    max_tokens=1024,
    tools=[{**tool, "strict": True} for tool in catalog_tools],
    tool_choice={"type": "any"},
    messages=[{"role": "user", "content": note}],
)
```

The model has to accept forced tool use, as Claude Opus 5 does. Claude Fable 5.2 and 5.1, Mythos 5.2 and 5.1, Opus 5.6 and 5.5, and Sonnet 5.6 and 5.5 return a 400 error for `any`.